# Design note: decorated functions instead of hand-written tool schemas

**Question.** A team is building an MCP (Model Context Protocol) server in Python so that Claude can call its tools. Should each tool's JSON schema, the metadata that explains when and how to use the tool, be written manually or produced by the official MCP Python SDK?

**Decision.** Use the SDK's decorators. In version 1 of the SDK, where `mcp` is a `FastMCP` server and `Field` is imported from `pydantic`, an entire tool fits in a few lines:

```python
@mcp.tool(
    name="add_ints",
    description="Add two integers together",
)
def tool_fn(
    a=Field(description="First number to add"),
    b=Field(description="Second number to add"),
) -> int:
    return a + b
```

**Reasons.**

- No JSON schema is written by hand. The SDK generates the full schema for Claude behind the scenes.
- The tool remains a straightforward Python function, which is easier to test and to maintain than a manual schema.
- Nothing is lost for Claude, since it still gets all the metadata needed to use the tool.
- Validation comes from the language itself. A parameter declared with a type hint, as below, is validated automatically.

```python
doc_id: str = Field(description="Id of the document to read")
```

**Convention for the team.** The `add_ints` example annotates only its return type, while the `doc_id` line annotates the parameter. New tools should put type hints on their parameters in order to get the automatic validation.